**`font-weight-*` tokens for MCP Apps**

The `font-weight-*` tokens set text weight in an MCP App, an interactive interface within a Claude conversation. The host client supplies four of them as CSS custom properties: `font-weight-normal` is 400, `font-weight-medium` is 500, `font-weight-semibold` is 600, and `font-weight-bold` is 700. This button uses the 600 weight:

```css
.button {
  font-weight: var(--font-weight-semibold);
}
```